To express how much surface of one kind, charged or hydrophobic, is concentrated in one neighbourhood of a protein, a 10 Å sum can be used in place of patch clustering. Each exposed residue of the class (relative accessibility ≥ 0.20, unbound) serves as a centre, the accessible surface of same-class exposed residues with a Cβ within 10 Å is added up, and the largest total is kept. Binder Gauntlet's developability descriptors call this a "surface region". Its back-tests page describes it as a residue-level analogue of the spatial-aggregation-propensity neighbourhood sum, "not a clustered patch".